An unexplained CA is a certificate authority that appears under **Certificates** on a Claude Enterprise MCP tunnel's page and that nobody can account for. Handle it with an Owner through the procedure for revoking an unused certificate, which begins by ruling out an old CA that an install still serves. Should the CA remain a mystery after that check, also carry out the response for a compromised MCP tunnel. That second procedure applies even when the Owner has already revoked the CA.